"Which of our two products is eating the budget?" asks the CFO of a company that makes a flashcard generator and a quiz grader. Each product has its own workspace on Claude Platform on AWS, but AWS Cost Explorer doesn't answer the question: it shows the aggregated Claude Consumption Unit (CCU) line item.

The breakdown is in the Claude Console. Its **Cost** page splits costs by model and by workspace, so the engineer can compare the two workspaces and see which models drive the spending.

When the CFO asks for a ceiling, someone with the Console's Admin role opens the **Spend limits** page and sets monthly limits for the organization and for its workspaces. Invoices don't come from either page, because AWS Marketplace manages invoicing for Claude Platform on AWS.